`client.beta().webhooks().verify(&body, &headers)?` is the Rust SDK method for checking a Claude Managed Agents (beta) webhook delivery, which is an HTTP request that carries an event to your server. It checks two things, the delivery's signature and its timestamp, and it returns the parsed event. The arguments are the raw request body and the request headers.

```rust
let event = client.beta().webhooks().verify(&body, &headers)?;
```